**Need a status request to outside counsel on one matter, today. Can litigation-legal do that without waiting for the weekly run?**

Yes. The `/litigation-legal:oc-status` command in Anthropic's litigation-legal plugin can be run ad hoc at any time, separately from its scheduled Monday morning run. To draft a status request for a single matter, pass that matter's slug, its short identifier:

```
/litigation-legal:oc-status --slug=[slug]
```

Running the command with no arguments applies the default filter instead of targeting one matter:

```
/litigation-legal:oc-status
```

Either way, the email drafts are written as markdown files to a folder dated by day under `oc-status/`.